**Q: Could someone paste the full toolset builder for a Claude Managed Agents agent in Java? I need approvals possible and no web access through the web tools, and I keep misplacing the `.build()` calls.**

This toolset sets the `auto` permission policy (Java SDK 2.63.0+) and disables both `web_fetch` and `web_search`:

```java
BetaManagedAgentsAgentToolset20260401Params.builder()
    .defaultConfig(BetaManagedAgentsAgentToolsetDefaultConfigParams.builder()
        .permissionPolicy(BetaManagedAgentsAutoPolicy.builder().build())
        .build())
    .addConfig(BetaManagedAgentsWebFetchToolConfigParams.builder().enabled(false).build())
    .addConfig(BetaManagedAgentsWebSearchToolConfigParams.builder().enabled(false).build())
    .build()
```

Pass the result to `.addTool(...)` on `AgentCreateParams.builder()`. All of these classes live in `com.anthropic.models.beta.agents`. With `auto`, a call can pause for approval, and the loop that streams session events answers it: `deny` when nobody is watching, and never `allow` for every call.